Input trimming and context lifecycle management are the two places to look for wasted tokens in an agent on Claude Platform. Input trimming covers dynamic filtering in the web fetch tool, image resizing, tool search with deferred loading, and programmatic tool calling. The context lifecycle covers context editing and automatic compaction. Both groups exist because most agent requests include tokens that never influence Claude's answer, and removing those tokens rarely lowers output quality. One caution applies: when Anthropic measured these levers, some of them did not save money.